Who is actually making these calls? A developer at a pet-insurance company asks this while preparing two credentials, one for her own tinkering and one for a claims-summary service.

On Claude Platform the answer is set by **Linked account**, a field in the Claude Console's **Create key** dialog that says who a Developer API key acts as. It has three kinds of value, each producing a key type:

- Her own name, marked **(you)**, produces a personal key.
- A service account produces a service account key, and only organization admins can pick one.
- **Not linked** produces a legacy workspace key, which shouldn't be used for new integrations.

She selects her name for the tinkering key. Since she isn't an organization admin, an admin has to pick the service account for the claims service's key.